The `/create-docker-mcp-tunnel` command of the MCP Tunnels plugin drives a Docker Compose quickstart that covers four things: certificates, proxy config, cloudflared, and a verifiable sample server. The command takes that quickstart end to end. MCP Tunnels, listed in the Claude marketplace, exists to connect Claude to a private MCP server through an Anthropic MCP tunnel.

```
/create-docker-mcp-tunnel
```